Leila's company hands out Claude access by team, using groups from its staff directory: research, support and product. As the Standard and Premium seats near retirement, she wants to be certain that no team gets left out of the new arrangement.

The place to check is the Enable group mapping table, part of the SCIM setup for Claude Enterprise. SCIM syncs users and groups from the company's identity provider. For the Claude Enterprise seat migration, every group that needs seats under the new consumption model should be listed in that table.

The table is at Organization settings → Organization and access → User provisioning → SCIM directory sync. Leila opens it, compares the listed groups with the teams that need Claude Enterprise seats, and makes sure that research, support and product all appear.